**Calling Retrieve remote session messages with curl**

Retrieve remote session messages is the Claude Compliance API endpoint that returns one remote session's transcript. The request is a GET with the session identifier in the path, an `anthropic-version` header, and the Compliance API key sent as a Bearer token in the `Authorization` header.

```bash
curl https://api.anthropic.com/v1/compliance/apps/sessions/remote/$CLAUDE_REMOTE_SESSION_ID/messages \
    -H 'anthropic-version: 2026-10-21' \
    -H "Authorization: Bearer $ANTHROPIC_COMPLIANCE_API_KEY"
```

Here `$CLAUDE_REMOTE_SESSION_ID` supplies the `claude_remote_session_id` path parameter, and `$ANTHROPIC_COMPLIANCE_API_KEY` supplies the key.